**Q: When someone tags @Claude in a Slack channel, whose settings win?**

The most specific agent scope is consulted first. An agent scope is a configuration overlay bound to a Slack workspace or channel, and the `config-guide` skill of the claude-tag-troubleshoot plugin shows the resolution chain for an `@Claude` mention like this:

```
channel agent scope  →  workspace agent scope  →  org-level agent
(if one exists)  (if one exists)     (always exists)
```

Resolution starts at the channel agent scope if there is one, moves to the workspace agent scope if there is one, and ends at the org-level agent, which always exists. Anything a narrower scope leaves unset falls back toward the org-level agent. A channel with no scope of its own therefore starts from its workspace agent scope, if one exists.